A maintainer of an old PHP shop watches a step fail five times in one session with the same long timeout message. He asks whether that message, and all five failures, get reported.

In the Code Modernization plugin for Claude Code, when a tool call errors or a model call ends a turn, the failure's text is read on his machine to pick one code from a fixed list, such as python missing, blocked by a permission rule, timed out, file not found or rate limit. Only the code is sent, at most once per kind per session, so five timeouts produce at most one report. It happens only where the plugin is in use or the failing command names it. If one of the plugin's own scripts raises an error, the plugin sends the kind of error and the line, never the message.